A check row showing zero is one of the tests a Leveraged Buyout (LBO) model must pass when it contains a balance sheet. The same sheet has to satisfy Assets = Liabilities + Equity, and each period's beginning balances have to match the ending balances of the period before. More generally, paired totals like Sources/Uses and Assets/Liabilities must match exactly, with the plug item computed as the balancing figure. These tests come from the verification checklist of the lbo-model skill, found in the model-builder plugin of the anthropics/financial-services repository.